`examples/Nike_Strip_Profile_Example.pptx` is the visual reference named by the fsi-strip-profile skill, which belongs to the investment-banking plugin in Anthropic's anthropics/financial-services GitHub repository. The skill creates strip profiles, meaning company profiles of one to four information-dense slides for pitch books, deal materials and client presentations. Claude is told to look at this PowerPoint file for layout inspiration. Its colors are not meant to carry over: the instruction is to adapt colors to each company's brand.